A contractor supporting several agencies may have a Claude for Government account in each agency's tenant. If one of those agencies needs everything done from its network to remain in its own tenant, it has to keep the contractor's other accounts from being used there. Claude for Government addresses this case with tenant restrictions: the agency's network appliance names the allowed tenants in a request header, and requests authenticating as any other tenant are refused.